**Q: Which Safety Cases API failures mean I should redo my access setup, as opposed to hunting for a bug in my request?**

Two symptoms send you back to the Safety Cases API's "Get access" procedure, where you compare your setup against each step.

The first is a 401, 403, or 404 error when you list Safety Cases. All three status codes share that remedy.

The second is a 403 on a request to read a flagged message, if you're on Claude Platform on AWS or Claude Models on Google Cloud (Anthropic managed). On Claude Platform, that same 403 has its own checks: an access token for flagged messages with the `flagged_messages:read` scope, the admin role for its user or service account, conflicting environment variables, and any IP allowlist.